Marguerite edits a museum newsletter and has a skill that drafts exhibit announcements. She wants the drafts to sound warm and look well laid out, and she has tried turning that into a pass/fail checklist. Every line she writes feels arbitrary.

Agent Skills evals don't ask for an assertion on everything. An assertion is a verifiable statement about what the output should contain or achieve, and assertions are reserved for things that can be checked objectively. Writing style, visual design and whether the output "feels right" are hard to decompose into pass/fail checks. Human review catches them better.

Marguerite splits the work. Objective points, such as whether the draft names the exhibit's opening date, go into `evals/evals.json` as assertions. For tone and layout, she reads the actual outputs of each test case alongside the grades and records specific feedback herself.